Canopy's top navigation is specified as a fixed header 56px high that stays sticky on scroll, with white text on forest green (#1B4332). Canopy is the JIRA-like app described by a build plan in Anthropic's archived riv2025-long-horizon-coding-agent-demo repository. The bar holds the logo with its leaf icon, a global search input focused with Cmd+K, a project selector dropdown, a "+ Create" button that opens the issue create modal, and a user avatar menu. Its notifications bell is only a placeholder for a future feature.